**`null` in `content_scan` or `content_scan.assessment`**

A `null` `content_scan`, or a `null` `content_scan.assessment`, means the Plugins API reports no completed scan for that plugin's served version. Testing for either is an optional, stricter rule in a Claude Enterprise security inventory, added on top of the basic tests for `reach` and scan results. The rule has a cost: where content scanning is off, it can flag every plugin.